**When does removing a tool kick in with the Anthropic Go SDK tool runner? Claude had already asked for it in the message I was processing.**

`RemoveTools` and `RemoveToolsByNames` take effect in the runner immediately. Any call to the removed tool gets the "not found" error result, and that includes a call in the message you were just handed. A call that has already started is the exception: it is not interrupted.

```go
runner.RemoveTools(dbQueryTool)
// or, by name:
runner.RemoveToolsByNames("db_query")
```

The removal lasts until you pass the tool to `AddTools` again. For a server tool such as web search, removal only tells the model. Both removal methods require the `inline-tools-2026-09-15` beta, which the runner leaves for you to add to `Betas`.